# Questions from administrators: Claude Desktop limits behind an LLM gateway

**Our gateway shouldn't display any limits. What does it return?**
Respond to Claude Desktop's `GET /api/oauth/usage` request with `404`, and the app shows no limits.

**Our credential helper gives a whole team the same key. Can we report that key's limits?**
No, return `404` here as well. If the gateway answered with the shared key's limits, every team member would see them as personal limits.

**Does the app call the usage route after every reply from Claude?**
Those calls are capped. For a user at 75% or more of a limit, Claude Desktop asks no more than once a minute after replies. For everyone else, it asks no more than once every five minutes. Other events, such as app start or opening **Settings > Usage**, also cause a request.

**Can we place text of our own near where people type?**
Yes, with a status line, which appears above the message box. You install a program on each user's device, and Claude Desktop runs it and displays the line that it prints.

**Can token counts reset on a calendar month?**
In Claude Desktop 20.24353.0 or later they can. The app's own per-user token limit, which is separate from the gateway's budget, can restart for all users at 00:00 UTC on the first of each month. Update your devices first. After that, set `inferenceTokenWindowPeriod` to `monthly` and `inferenceTokenWindowHours` to `720`.

**Why did our Claude apps gateway stop starting after that change?**
A Claude apps gateway that doesn't know `inferenceTokenWindowPeriod` doesn't start while that key is in its configuration.